Marta runs operations at a mid-sized design firm, and several times a week someone asks her how much is left in a budget or which software the company is still paying for. She would like to type such questions in ordinary language and get an answer. The Payhawk plugin, listed in the Claude marketplace at claude.com/marketplace/plugins/payhawk, is built for this. Its tagline is "Ask and act on company spend: cards, invoices, travel". The plugin brings spend management into Claude, so a user can ask in plain language about expenses, corporate cards, balances, budgets, suppliers and subscriptions. Marta's firm needs an active Payhawk account; she then adds the plugin from its listing with "Add to Claude" and connects with her Payhawk login via OAuth.